A woodworking shop's cut-list calculator still runs on an older Claude model, from before adaptive thinking. To get fewer arithmetic slips, the developer has been appending "work it out slowly" to each prompt.

Older models have a dedicated Claude API setting for this: extended thinking with a fixed budget, which lets the model reason before it replies. Set `type` to `enabled` and give `budget_tokens` a number that meets two limits: at least 1024, and less than `max_tokens`. A budget of 800 is too small, and one equal to `max_tokens` is too large. Valid Python SDK arguments to `client.messages.create()`:

```python
max_tokens=16000,
thinking={"type": "enabled", "budget_tokens": 6000},
```

This form won't survive every upgrade. `budget_tokens` is deprecated on Opus 4.6 and Sonnet 4.6, and returns a 400 on Fable / Mythos 5/5.1/5.2, Opus 4.7+, Sonnet 5+ and Claude Haiku 5.5.